# Worked example: opening an Artifact version archive

An engineer downloads a multi-file Code Artifact version through Anthropic's Compliance API, asking for a ZIP archive:

```bash
curl "https://api.anthropic.com/v1/compliance/apps/code/artifacts/$ARTIFACT_ID/versions/$VERSION_ID?multi_file_format=zip" \
    -H 'anthropic-version: 2026-10-21' \
    -H "Authorization: Bearer $ANTHROPIC_COMPLIANCE_API_KEY" \
    -o version.zip
```

**First, the layout.** The archive opens to one top-level folder, named for the Artifact and version. Inside are the index, `files.json`, and a `files/` folder with the files that the archive includes. The index is written last, so an archive that would not open, or that had no `files.json` in that folder, would count as incomplete.

**Next, the metadata.** In `files.json`, `artifact_id` and `version_id` match the request. `title` is the version's title, or the version's ID when no title is kept. `created_at` is the publish time in RFC 3339 UTC, and it is null when that time is not known.

**Then, the contents.** The status was `200`, but an archive can leave out some or even all of a version's files under that status. The engineer therefore reads both lists: `files` shows what the archive holds, and `omitted_files` shows what it leaves out. Had every file been left out, there would be no `files/` folder at all.

**Last, a single file.** Each `files` entry has `original_path` (the path in the version), `exported_as` (the path in the archive), `sha256` in lowercase hex, `size_bytes` before compression, and `mime_type`. The `exported_as` value is the top-level folder, then `files/`, then `original_path`. Names that could not be saved or opened safely on every operating system are changed, so the engineer locates the file by `exported_as`.